# Troubleshooting: a Claude Code background session doesn't use your LLM gateway

**Symptom.** You exported `ANTHROPIC_BASE_URL` in your shell to point Claude Code at an LLM gateway. A background session in agent view (`claude agents`, research preview) doesn't pick it up.

**Cause.** A gateway URL that is only exported in the shell is forwarded, along with the `ANTHROPIC_CUSTOM_HEADERS` and credential exported with it, only when two checks pass.

1. The supervisor, which stops and restarts the processes of background sessions, was itself started from a shell that exported the same gateway.
2. You did one of these four things:
   - backgrounded your own session with `←` or `/background`
   - dispatched a session into the directory you're in
   - woke a stopped session in the directory you're in by attaching or replying
   - restarted a session in the directory you're in with `claude respawn`

Even when forwarding succeeds, the gateway applies only to that session's running process. Claude Code never writes it to disk.

**If the gateway fronts a cloud provider.** The dispatching shell must select the provider and export both the gateway endpoint and the provider's auth-bypass flag:

```bash
export CLAUDE_CODE_USE_VERTEX=1
export ANTHROPIC_VERTEX_BASE_URL="https://gateway.example.com"
export CLAUDE_CODE_SKIP_VERTEX_AUTH=1
```

Claude Code forwards the endpoint and flag as a pair, with `ANTHROPIC_CUSTOM_HEADERS`. The two checks above still apply, and this forwarding is also limited to the running process.

**Fix.** Move the gateway variables out of your shell exports and into the `env` block of a settings file. Background sessions read that block with the rest of their settings.